**Cost note: two latency options on Claude that raise the bill**

*Context.* A research agent on the Claude API is too slow, and the project has a cost limit per task. Two of the proposed experiments go "up" instead of "down". Both are legitimate, and both must be charged against that limit.

*Option A: a higher effort level.* Effort determines how many tokens Claude spends. Thinking is only part of that spend: text and tool calls are included, and the split among the three differs from model to model. A sweep, meaning a run of the eval at each level, should cover levels above the model's default along with those below it. A higher level is a paid lever, so whatever it adds to each task is counted against the limit.

Two conditions apply before running it. First, the levels a model accepts depend on the model and on the `thinking` setting that the agent's requests send, so the sweep is restricted to levels accepted with that setting. Second, defaults differ between models, which means "above the default" names a different starting point on each one. The agent's requests should set effort explicitly.

*Option B: a larger model.* A more capable Claude model sometimes completes a task in fewer turns, and for an agent that can mean a shorter wait. The word "sometimes" matters, and only the eval shows whether it holds for this workload. The larger model's extra cost per task counts against the same limit.

*Recommendation.* Run both experiments, and report for each the time measured and the cost added per task, so that the result can be checked against the limit.